**Where Claude's citations feature runs**

Citations are a Claude Platform feature that grounds an answer in documents supplied with the request. When a developer enables them on a document, Claude's response comes back as text blocks, and the blocks that make a supported claim carry a `citations` list pointing to the exact passage behind it.

Model choice places no limit on the feature. Every Claude model supports citations, so a team can select a model for other reasons and still receive cited responses. No dedicated citation model exists that a developer has to switch to.

The API surface does matter. Citations are delivered through the Messages API, and Managed Agents does not offer them. An application that depends on structured citation objects therefore sends Messages API requests.

Hosting is broad. The Messages API provides citations, for all models, on seven platforms:

1. Claude API
2. Amazon Bedrock
3. Amazon Bedrock (bedrock-runtime)
4. Claude Platform on AWS
5. Claude Models on Google Cloud (Anthropic managed)
6. Claude Models on Google Cloud (Google managed)
7. Microsoft Foundry

Three of these belong to the Amazon family, two are Google Cloud variants, one is Microsoft's, and one is the Claude API itself. The feature's status is stable on each of them.

Of the three questions a developer might ask about availability (which model, which platform, which API), only the last rules anything out: all models qualify, all seven listed platforms qualify, and Managed Agents is the excluded surface.